**We dropped API keys in favor of Workload Identity Federation tokens. I take it the IP allowlist only checks key-based calls?**

It checks both. In a Claude Platform organization, the beta IP allowlist applies to covered Claude API endpoints whether the caller authenticates with an API key or with a Workload Identity Federation token. The covered Claude API endpoints are:

- Messages
- Message Batches
- Token counting
- Models
- Files
- Skills

A job that counts tokens or uploads a file with a federation token therefore needs a listed public IP address, just as a key-based Messages call does. The allowlist also restricts UI access to the Claude Console, so the people who use the Console need to connect from listed ranges as well.